Confirming that a new Claude Code slash command works starts with running it as `/command-name`. Three features then get checked: the arguments, the bash execution that places command output in the prompt, and the `@` file references. Those checks make up the testing step, which falls between adding frontmatter and refining, in the plugin-dev command-development skill's workflow in anthropics/claude-plugins-official.